Claude Duet's sign-in form, the place where a user types a password for Anthropic's agent to log in to a site, appears only inside the Claude app and only during a sign-in the user asked for. It never arrives as a link, a text message, an email, or a website other than claude.ai. Anthropic warns that if something that looks like Claude Duet asks for a password anywhere else, it is not legitimate.